**`EnvironmentWorker` behavior when a work item has no `secret`**

`EnvironmentWorker` fails a work item that comes without its per-session `secret` when two conditions hold: memory support is enabled on the worker, and the session has memory stores attached. It does not fall back to running the session without memory. This applies to self-hosted Claude Managed Agents (beta) workers in Python, TypeScript and Go, where the secret authenticates the download of each store. Memory support counts as enabled unless the sync interval was set to `None`, `null` or a negative duration. Per-session containers usually receive the secret as `ANTHROPIC_WORK_SECRET`.